**I assume the Email Marketing for GoHighLevel plugin only handles email campaigns, given the name. Right?**

That assumption is mistaken. The listing for Email Marketing for GoHighLevel in the Claude marketplace says you get all MakeBox tools for GoHighLevel, not only the ones for email campaigns. It puts the total at more than 700 actions, spread across contacts, conversations, calendars, deals, workflows, invoices, social posts, AI agents and more. Most of the plugin's skills focus on writing, scheduling and measuring emails, but by the listing's account the tools you can reach extend to those other parts of GoHighLevel.